A business student is reading through customer stories about companies that use AI, and one company keeps appearing in her notes without a clear description of what it sells or to whom. She wants a single accurate line before she cites it.

The company is HubSpot, the subject of a Claude Platform customer case study titled "HubSpot reclaims time for creativity with Claude." The case study lists HubSpot as a large software company in North America. It describes HubSpot as an agentic customer platform that helps marketing, sales and customer service teams drive growth. HubSpot serves hundreds of thousands of customers worldwide, ranging from startups to enterprise organizations, and its tools are designed to unify customer context to make growth easier and faster.